The ip-legal plugin in Anthropic's claude-for-legal repository can work with five kinds of integration:

- IP management systems: Anaqua, CPA Global, PatSnap, Clarivate
- Patent research: Solve Intelligence
- Legal research: CourtListener, Descrybe
- Document storage: Google Drive, SharePoint, Box
- Slack

None of them is required. The plugin's cold-start-interview skill tells users that core features work with file access alone.